**Q: Is the "Notes / limitations" part of a claude-code-playground README just a list of known bugs?**

It is broader than that. The entry README template in Anthropic's claude-code-playground repository asks authors to use "Notes / limitations" for four kinds of things: known rough edges, things that are hard-coded, what the author would do differently, and anything a reader should not rely on. Rough edges are one item among these. A value hard-coded into a demo belongs in this section too, as does the author's hindsight about a better approach, or a warning that readers should not depend on some part of the entry. In the template, the section sits after "Run it" and before "Dependencies".